**The sample key `<pick-a-strong-server-api-key>`**

The value `<pick-a-strong-server-api-key>` is the sample server API key for self-hosted Claude Managed Agents, and it is publicly known. When you upgrade from 0.17.0 or earlier, the new release doesn't start with it. Replace it on the running release while no session is running, using a key generated with:

```bash
openssl rand -hex 32
```

After your servers restart, a client that still sends the sample key gets a `401` error.